The roadmap-update skill in Anthropic's product-management plugin recommends keeping track of how often a roadmap changes. Its reason is a warning about what a high rate of change can mean: "Frequent changes may signal unclear strategy, not good responsiveness." The recommendation is one of the skill's measures for avoiding roadmap whiplash.